Tax season triples the traffic to a bookkeeping chatbot. Its engineer had configured backup models months earlier and deleted the error-handling code, assuming that a busy first model would hand its work to the next one. Now users see overload errors.

The configuration was server-side fallback, a beta feature of the Claude Messages API set with the `fallbacks` field and the `server-side-fallback-2026-07-01` beta. It responds to one kind of event: a safety classifier declining the request. It isn't a remedy for availability problems. When the first model hits a rate limit, is overloaded or returns a server error, the app receives that error as usual and no fallback model is tried.

The engineer restores the handling for those three errors. Rate limits also matter on the other side: each attempt counts against its own model's limits, and if the fallback model has no room, the app gets the refusal.